**Why trust does not persist in the home directory in Claude Code**

Workspace trust granted in the home directory is never saved, and from July 18, 2026 Claude Code said so directly in an error message. Version 2.1.214 reworded that workspace-trust error to explain the limitation and to recommend starting from a project directory. The message that was improved belongs to the `claude rc` command.